People who get answers from an app built on Claude may want to confirm that those answers match the documents behind them. A developer can give users that ability to check Claude's responses against the files the app supplied. The feature that makes this possible is citations, and the benefit applies when citations are turned on.